**I'm an engineering director rather than a security person by title, so I'm guessing Claude for Security Leaders, Level 2 isn't meant for me?**

It can be. Anthropic lists engineering leaders who own the security of their code among the people who should attend "Claude for Security Leaders, Level 2." The other group is security individual contributors and leaders, ranging from engineers, analysts and architects to managers, directors and VPs. Their fields can be application and product security, security engineering, security operations, cloud and infrastructure security, or DevSecOps. If you are responsible for the security of your team's code, your role is one the workshop names.